**Carrying deal details into post-closing tracking**

A post-closing tracker needs the deal code, the target, the close date and the deal lead. Those four details are kept in `deal-context.md`, a file from the M&A cold-start, and Claude is instructed to load them from there. Post-close items are to be carried over from `closing-checklist.yaml` when such a file is present. Setup otherwise proceeds with the artifacts on hand, whether a purchase agreement, a deal summary or a closing checklist. The skill giving these instructions is `integration-management`, in the corporate-legal plugin of Anthropic's claude-for-legal repository.